# Briefing for plant managers: what is checked before OEE reaches the morning report

Claude for Manufacturing is a plugin in the GitHub repository `anthropics/claude-plugins-official`. It is a reference implementation that is not actively maintained or monitored. Its `daily-production-report` skill handles OEE, the figure obtained by multiplying availability, performance and quality, and the skill's file `reference/oee.md` sets out five sanity checks to run before reporting.

Two of the checks test range: each component has to sit within 0–100%, and so does the composite. One tests the counts, asking whether total count equals good plus scrap plus rework. Another compares times, confirming that run time is not greater than planned production time. The last tests coverage, asking whether every asset in the plan appears in the output.

The coverage check deserves the closest reading, because the file singles it out as the one most likely to be got wrong. Its position is that "A missing asset is not a 0% asset." A machine that produced no data has an unknown OEE. Scoring it as zero has two effects that the file names: the plant average is dragged down, and a maintenance crisis is invented.

For a manager reading a report built to these rules, a planned machine without data should appear by name as not reported. The skill tells Claude to leave that machine out of the plant average and to state the exclusion in the report.